Here is the body of an `external_storage.failed` event, which Claude Platform organization webhooks (beta, Claude API) send when a customer-owned storage bucket fails Anthropic's daily check:

```json
{
  "type": "event",
  "id": "whe_2b7e9d4c1a6f8035e2d9b6c3a0f51e84",
  "created_at": "2026-12-02T06:41:19.305127Z",
  "data": {
    "type": "external_storage.failed",
    "id": "estrg_01SDCCSbTxrXDpWc1phhtcfK",
    "organization_id": "org_011CZkZBj9RsYd3wNcHvKq6t"
  }
}
```

The `estrg_` value in `data.id` identifies the bucket. Nothing in the payload explains the failure or lists the workspaces that use the bucket. `created_at` is the time of Anthropic's first attempt to send the event, which differs from the time the check ran.